`/feedback` in Claude Code is the step to take when response quality still seems off after you have checked the model, effort level, context usage and instructions. Describe what you expected and what you got. The submission includes the conversation transcript, which gives Anthropic the fastest way to diagnose a real regression. The command can be unavailable in some environments, for example when an organization's policy disables it.